**Exporting a variable in the shell, then wondering where it belongs**

A florist chain runs its Claude Enterprise connection on one Docker host. When the office adds a mandatory web gateway, the developer types the gateway's address into a terminal session and then looks for the proper place to record it.

For an MCP tunnel in Claude Enterprise on Docker Compose, the forward proxy's address goes in `docker-compose.yaml`. This line is added under `environment` for two services:

```yaml
HTTPS_PROXY: http://proxy.example.corp:3128
```

The `tunnel-client` service has an `environment` key already, so the line joins that key. The `setup` service needs an `environment` key added first. One exception applies: an install that deleted `setup` in order to use its own server certificate skips that service and edits `tunnel-client` alone. The address starts with `http://`, and `HTTP_PROXY` is not set.